**In plain terms, how does Claude Enterprise decide which spend limit applies to a given employee?**

The Spend Limits API calls the limit that applies to a member their *effective spend limit*, and it resolves that limit from a hierarchy of scope levels. A per-user override, meaning a limit set on that one person, takes priority whenever it exists. Without an override, the member inherits a limit from one of three places: their group, their seat tier or the organization-wide default. The group level only comes into play if your organization uses group-based limits. You don't have to trace the hierarchy yourself, because `GET /v1/organizations/spend_limits/effective` returns the resolved limit for each current member. This API is for Claude Enterprise organizations only.